Global Premier is the top tier of the Claude Partner Network. It requires 1,000 certified practitioners, 100 customers across three regions and 15 public customer endorsements. Tier standing in the network generally combines certified practitioners, deployed customers and public customer references. Anthropic's announcement of July 23, 2026 gave October 1 as the date of the next tier review, when the criteria would be evaluated across the network.